Who claims the work and who launches the sandbox separates the three ways to run one self-hosted sandbox per session in the Claude Managed Agents beta. If your code should handle both jobs, the option is the SDK poller. To leave claiming to the `ant` CLI while a script of yours launches sandboxes on any platform, choose a spawn script. When Anthropic's dispatcher should claim work and start one pod per session on your Kubernetes cluster, the Helm chart is the fit.